**The `requests` field on cost rows**

`requests` is one of the fields in the `cost` object returned by `GET /v1/organizations/analytics/cost`, part of Claude Platform's beta Usage and Cost Analytics API. Grouping by `cost_type` (a row per cost type) or `token_type` (a row per token type) makes it `null` on all rows. Either dimension alone has that effect. A `cost` object from such a query looks like this:

```json
{
  "currency": "USD",
  "amount": "41280.000000",
  "list_amount": "51600.000000",
  "requests": null
}
```